# Design note: storing nulls from Get Connector Usage

Our warehouse loads rows from `GET /v1/organizations/analytics/connectors`, the beta Claude API analytics endpoint open to Claude Enterprise organizations with a `read:analytics` key. The columns below stay nullable, and the loader never replaces null with 0.

**Auth counts.** `managed_auth_distinct_user_count` (users on the organization-managed Enterprise Managed Auth credential) and `individual_auth_distinct_user_count` (users on their own credential) are null when:

- managed-auth reporting is not enabled for the organization;
- the value cannot be attributed to the row;
- no credentialed requests and no managed-token mint events (provisionings of a managed credential) were observed that day;
- the day predates 2026-07-01, since the data is forward-only with no backfill.

Once such activity is observed and attributed, both fields are filled, and 0 then means a bucket with no users. Rollup requests (`starting_date`/`ending_date`) that start before 2026-07-01 return null for every managed-auth field. Those starting on or after it return exact counts of distinct users with at least one qualifying day.

**Call counts.** `read_call_count`, `write_call_count` and `unclassified_call_count` are null if the read/write split is not enabled or the day is before 2026-05-29. Range totals are sums of daily values, except that a window extending before that date is null as a whole, and rollup mode enforces both rules. Non-null early values still need care, because classification began with Claude in Office on 2026-05-29, Claude Code on 2026-05-30, claude.ai on 2026-06-01 and Cowork on 2026-06-02. Cowork clients predating annotation forwarding produce unclassified calls.

**Labels.** `connector_display_name` is null for already readable names, for ids that match none of the organization's connectors, and when resolution is not enabled. It gets no unique constraint, because display names can repeat, and a connector's claude.ai usage may arrive in a separate row with a readable `connector_name`.